**Questions and answers on numbers in the Clinical Trial Forecast claims step**

*What is the claims step?*
Clinical Trial Forecast, a skill in Anthropic's anthropics/life-sciences repository, writes a report on a trial's probability of success. In the claims step, Claude follows a claim-extraction prompt to list the report's headline claims for checking.

*Which text does Claude read for this step?*
It reads all of `report/claims_source.md`. That file contains the report as far as its first Appendix heading.

*Which numbers does the prompt ask for?*
A quantitative fact is extracted when a recommendation or an estimate rides on it. The named kinds are:

- trial design facts
- prior-phase results
- placebo rates and attrition
- precedent effect sizes
- attenuation factors
- failure-mode rates
- regulatory rules and timelines
- costs

*Can every number go to the claim checkers?*
No. For each claim Claude writes `public_claim` and `public_context`, standalone restatements for checkers who work from public sources. Confidential material stays out of both fields.

*What counts as confidential?*
The test is where the information came from. Whatever comes only from the person's request in `question.md`, or from the background they placed in `intake/`, is confidential. The prompt's examples are a bar, a threshold, a definition of success and any other figure the request set. A prior-phase result that is a public fact keeps its exact number in the restatement, while a threshold that exists only in `question.md` is left out.